Metrics logging and GitHub analytics are separate organization settings for Claude Code, and the Claude Compliance API reports a change to either under its own identifier. The state before the change is `previous_value` and the state after it is `current_value`; both are true, false or null, and both may be omitted. After calling `GET /v1/compliance/activities`, check the `updates` of a `ClaudeOrganizationSettingsUpdated` activity for `"claude_code_metrics_logging_enabled"` (metrics logging) or `"claude_code_github_analytics_enabled"` (GitHub analytics).